To let a user review a skill's test outputs and benchmark numbers, no custom HTML has to be written, because a ready script creates the viewer. It runs in the background, and `VIEWER_PID=$!` keeps its process ID:

```bash
nohup python <skill-creator-path>/eval-viewer/generate_review.py <workspace>/iteration-N --skill-name "my-skill" --benchmark <workspace>/iteration-N/benchmark.json > /dev/null 2>&1 &
VIEWER_PID=$!
```

Starting with the second iteration, the command also takes `--previous-workspace <workspace>/iteration-<N-1>`. The script, `generate_review.py`, belongs to the skill-creator skill in Anthropic's claude-plugins-official repository.